To inspect workflows in Prefect Cloud from Claude, the Claude marketplace offers a plugin that makes the connection through hosted tools. Those tools are read-only. The plugin is named Prefect, and its listing sums up the purpose in a three-word tagline: "Inspect Prefect workflows."